**Checklist: actions that send no Managed Agents webhook**

A missing webhook from Claude Managed Agents is often correct behavior. Before suspecting delivery, compare the action with this list. Names in code font are webhook `data.type` values.

- **You edited an agent and saw no `agent.updated`.** That type fires when a new agent version is published. An update that creates no new version is silent. The other agent types are `agent.created`, `agent.archived` and `agent.deleted`.
- **You updated an environment with identical values.** `environment.updated` needs one or more fields to change, so a no-op produces nothing.
- **You archived an environment twice.** Only the first action emits `environment.archived`. Deleting it afterwards still emits `environment.deleted`. New environments emit `environment.created`.
- **You archived a memory store twice.** `memory_store.archived` follows the same rule and stays quiet for a store that is already archived.
- **You deleted a memory store and expected an event per memory.** The delete removes its memories and versions without individual events. One `memory_store.deleted` is the whole signal, and it fires even if the store was archived first.
- **You ran a deployment manually.** `deployment_run.started`, `deployment_run.succeeded` and `deployment_run.failed` belong to scheduled runs only. For those, a shared `data.deployment_run_id` links the start to the result.
- **The primary thread of a multiagent session ended.** `session.thread_terminated` covers child threads that complete or are archived. Watch `session.status_terminated` for the primary thread.

The opposite surprise exists too: `memory_store.created` can arrive when you created nothing, because an Anthropic-operated process that clones one of your stores also triggers it.